An engineer porting a sports-league scheduling assistant out of its Python prototype types a setting name from memory and cannot find it in the new language. The setting tells the Claude API to drop stale thinking blocks from turns reinserted after threshold compaction, the beta Messages API feature that replaces older context with a summary.

This thinking block binding setting is `prefix_mismatch_behavior`, and its casing follows the SDK language:

| Language | Spelling |
|---|---|
| Java | `prefixMismatchBehavior` |
| PHP | `prefixMismatchBehavior` |
| C# | `PrefixMismatchBehavior` |
| Go | `PrefixMismatchBehavior` |

Java and PHP begin with a lowercase letter, while C# and Go capitalize it. Set it to `"drop_block"` and send the `thinking-binding-controls-2026-08-01` beta header. On Claude Sonnet 5.5 and Claude Haiku 5.5, it works only with `thinking: {"type": "adaptive"}`, and other thinking settings on those models require removing the blocks in application code.